Ingrid, a data scientist, has a Claude project for a forecasting model. She wants to explore a wildly different approach with fresh eyes, unaffected by what Claude remembers of earlier decisions, and she doesn't want the experiment remembered later as a real plan.

Claude's memory can be turned off for a single chat, either inside or outside a project. Ingrid starts a new chat in the project, opens the "+" menu and turns off "Memory." The timing matters: this has to happen before she sends her first message.

A project chat started this way neither uses the project's memory nor adds to it. The switch covers only that chat. Memory is on by default on Free, Pro, Max and Ultra plans, while owners control its availability on Team and Enterprise plans.